Every Friday, a clinic receptionist pastes next week's staff rota into an AI system and tells it to rearrange the entries alphabetically by surname. She decides what needs doing, says so, and takes the result. Asked in a staff survey how she works with AI, she is unsure what to call this.

The term she needs is Automation, as defined in Claude Academy's course "AI Fluency: Framework & Foundations". In the lesson "Why do we need AI Fluency?", Automation is the way of engaging with AI in which the AI completes specific tasks based on the person's instructions. Her rota request fits because the task is specific and the instruction comes from her. The lesson sets Automation beside two other modes: Augmentation, a partnership in creative thinking and task execution, and Agency, where the AI is configured to work independently.